# Design note: a weekly webinar pipeline in Claude Cowork

**Goal.** Blog, LinkedIn thread, and social drafts are ready the morning after each webinar, written to house standards, without anyone restating those standards.

**Component 1: a project.** Each webinar has its own folder inside a parent folder named Webinars. Because the task repeats after every webinar, the project is created from that parent folder, which keeps instructions, memory, and scheduled runs attached.

**Component 2: a custom skill.** During a manual run, the writer tells Claude the team's rules, including word counts and voice references, and then asks Claude to make the work so far into a skill called `/repurpose-webinar`. The writer reviews the skill and saves it if Claude has not done so. From then on it runs with those standards. Sharing it with teammates means no one has to re-derive the house style.

**Component 3: a scheduled task.** It can be created by opening Scheduled in the sidebar or by asking Claude:

```
Set up a scheduled task: run /repurpose-webinar every Friday at 9am against the newest transcript in the Webinars folder, and write the blog, thread, and social drafts to that webinar's folder.
```

The task picks up the newest transcript automatically and places the drafts in that webinar's folder.

**Constraint.** The Webinars folder lives on a computer. Claude can use it during a scheduled task only when that computer is on and awake and the Claude desktop app is open, so the machine has to be left in that state on Friday mornings.